**I assumed every skill in the Bondery plugin for Claude needs Full access, since they all work with my contacts. Is that right?**

No. Three of the Bondery plugin's skills are marked read only: catch-up, get-to-know and reach-out. They look at what Bondery holds, to brief you on a person, research someone before you meet, or list who to contact this week. Two skills need Full access: remember, which saves a person, conversation or note in Bondery, and share-person, which emails a contact card to other people. The dividing line matches what the skills do, since the read-only ones retrieve information while the Full access ones save or send it.